**Reviewing a PR that adds compaction to our Rust Claude client. What exactly must be on the params before I approve?**

Check for a pair of setters, because compaction (beta) in the Claude API Rust SDK needs both. One is `.add_beta("compact-2026-01-12")`, which supplies the beta header. The other is `.context_management(...)`, holding a `BetaContextManagementConfig` with a `BetaCompact20260112Edit` added as the compaction edit. The likely mistake is a diff with only the second: setting a beta field doesn't add its header, so `add_beta()` must appear explicitly. A correct version looks like this, with all types imported from `anthropic::types::beta::messages`:

```rust
let params = MessageCreateParams::new("claude-opus-5-6", [BetaMessageParam::user("Hello")], 16000)
    .add_beta("compact-2026-01-12")
    .context_management(BetaContextManagementConfig::new().add_edit(BetaCompact20260112Edit::new()));
```

Confirm as well that the call goes through `client.beta().messages()`.